Anthropic's "Zero Trust for AI agents" guide describes how quickly a vulnerability can now become an exploit. According to the guide, frontier AI models are compressing the timeline between vulnerability and exploit from months to hours. It also comments on the expense, saying this happens at a marginal cost measured in dollars. The guide presents the compression as ongoing and as part of its case that threats are accelerating.